**Sending or setting aside a permission comment in Claude Code**

To send a typed note together with your Yes or No on a Claude Code permission prompt, press `Enter` while the comment field is open; an empty field sends the answer alone. To step out of the field without answering, press `Tab`, or `Shift+Tab` on file prompts such as Edit and Write. The text is sent only if you press `Tab` once more before you answer. In versions earlier than v2.1.235, `Shift+Tab` behaved differently there: it selected the session-long approval and the comment was dropped.